Finding trials by phase, by sponsor, by recruitment status or by intervention, in any therapeutic area, is how a user follows clinical pipelines from within Claude. This pipeline tracking is one of the capabilities named in a Claude marketplace listing for biopharma data. The plugin that offers it is DrugBank, which brings DrugBank's Biopharma OS into Claude.